To find out why a social media post failed in JuzPost, a user of the JuzPost - Social Media Scheduler plugin for Claude can bring up the JuzPost queue. That view lists failed posts together with scheduled and draft ones, and it states the reason for any failure. The command that displays it is `/queue`.